**Our lab uses several AI tools. Aren't the "good habits" in Claude Academy's AI Fluency for Scientists only going to work with Claude?**

No, they aren't tied to Claude. The "Build good habits for working with AI" section of AI Fluency for Scientists (beta) teaches seven habits, and they apply to any task and any AI tool. The reasoning is that the way you work with an AI affects the result as much as what you ask it for. The habits are meant to get you better results while keeping you in control, so the thinking and the decisions remain yours as the scientist.